**What must be set before a pitch-deck agent goes live**

Getting a pitch-deck agent running as a Claude Managed Agent from anthropics/financial-services requires an Anthropic API key plus the MCP (Model Context Protocol) URLs for the two data connectors, CapIQ and Daloopa. With those in the shell, a single command run inside `managed-agent-cookbooks/pitch-agent` does the deployment:

```bash
export ANTHROPIC_API_KEY=sk-ant-...
export CAPIQ_MCP_URL=... DALOOPA_MCP_URL=...
../../scripts/deploy-managed-agent.sh pitch-agent
```

These steps belong to the Pitch Agent managed-agent template, whose steering events (instructions sent to the running agent) can be found in the file `steering-examples.json`.